**The `PORT` environment variable in Claude Desktop previews**

`PORT` carries the port assigned to a dev server previewed in the Code tab of Claude Desktop, and your server should read its port from that variable. When Claude moves the server to a different port, it makes one further adjustment: a `--port` or `-p` value in `runtimeArgs` is rewritten to match. `runtimeArgs` is the array in `.claude/launch.json` that holds the arguments for the command that starts the server.